# Overlap: the principle behind replacing an Admin API key

Programs that manage an organization on Claude Platform can authenticate with an Admin API key. Depending on the key, such a program manages members through the Admin API or reports usage and cost, but the key can't call Claude itself. Two kinds exist. A Console Admin API key belongs to a Claude Console organization (`platform.claude.com`), and an Enterprise Admin API key belongs to a Claude Enterprise organization (`claude.ai`). On Claude Models on Google Cloud (Anthropic managed) or Claude Platform on AWS, that platform's credentials are used instead.

An Enterprise Admin API key has no expiry. No date forces it out of service, so changing it is something an administrator starts on purpose, by replacing it.

Both kinds are replaced the same way, in three steps:

1. Create a new key, following the steps for your kind of organization.
2. Point the program at the new key and confirm that its calls succeed.
3. Delete the old key.

The sequence produces an overlap. From step 1 until step 3, two keys exist at once. The new key is made while its predecessor is still in place, and the predecessor is removed only once the program runs on the new key and its calls have been checked. Deleting first would reverse this order and leave the program without the key it depends on before a replacement had been tested.

Step 3 is where the two kinds diverge. A Claude Console organization ends the replacement on the **Admin keys** page in the Claude Console, where the old Console Admin API key is deleted. A Claude Enterprise organization deletes its old key on the API settings page in claude.ai.